Allow once, Always allow, and Don't allow are the three choices shown when an action needs approval, for example when a question about free time this week requires calendar access or a request for dinner spots requires location. The prompt arrives in the context of the request and explains plainly why the access is needed. This is how Claude for iOS asks for permission for features like calendar and location, while health permissions follow a different process.